**What's the URL for canceling a Claude dream on Google Cloud, the Anthropic-managed setup? And how do I authenticate?**

On Google Cloud (Anthropic managed), the request goes to `claude.googleapis.com`, with your project and workspace in the path and the location set to `global`. The bearer token comes from `gcloud auth application-default print-access-token`:

```bash
curl https://claude.googleapis.com/v1/projects/$ANTHROPIC_GOOGLE_CLOUD_PROJECT/locations/global/workspaces/$ANTHROPIC_GOOGLE_CLOUD_WORKSPACE_ID/invoke/v1/dreams/$DREAM_ID/cancel \
    -X POST \
    -H 'Content-Length: 0' \
    -H 'anthropic-version: 2026-10-21' \
    -H 'anthropic-beta: dreaming-2026-04-21' \
    -H "Authorization: Bearer $(gcloud auth application-default print-access-token)"
```

The dream path, `/v1/dreams/$DREAM_ID/cancel`, follows the `/invoke` segment, and the POST body is empty. This call stops a `pending` or `running` dream, which is an asynchronous job that reorganizes a memory store. The Dreams API is in research preview and may change without a deprecation period.